A researcher who needs to validate a hypothesis through cohort-level survival analysis, analyze a complex spatial tumor microenvironment, or quantify distinct cell types has an agent intended for these tasks in the Claude marketplace. Owkin's listing there says researchers can do all three with HistoPLUS, an agent that draws on H&E slides from the TCGA database and that the Owkin connector currently powers.